A claude.ai project upgrade leaves existing chats and sessions where they are. The upgrade archives the classic project and creates an upgraded project in the new projects experience, but usage from any chat or session that started before the upgrade still counts under the classic project. That usage also counts under the classic project's tags. Project tags are in beta on Claude Platform.